**Pointing Claude Code at two MCP resources at once**

Suppose you want Claude Code to compare a database schema from one MCP server with a document from another. You can name both in the same prompt, since there is room for multiple resource references:

```text
Compare @postgres:schema://users with @docs:file://database/user-model
```

Here `postgres` and `docs` are server names, and what follows each name's colon identifies the resource. Single references such as `@docs:file://api/authentication` or `@github:issue://123` are built identically. All of them follow the pattern `@server:protocol://resource/path`, which a `claude -p` run treats as plain text.